A third of the cost per support ticket disappeared on Claude Opus 5 when a single instruction was deleted from the system prompt. Deleting a different instruction saved nearly the same amount. Both results come from Anthropic's 44-ticket support-desk evaluation, which measured prompting habits inherited from older Claude models one at a time. The instruction worth a third was "verify twice", and the close second was "be maximally thorough". A developer auditing a prompt after moving to Claude Opus 5 can look for both.